**`oidc.extra_auth_params` (Claude apps gateway)**

`extra_auth_params` in `gateway.yaml` appends query parameters, verbatim, to the authorization request that the Claude apps gateway sends to the identity provider (IdP). It is the override mechanism for IdP-specific behavior: `access_type: offline` for Google refresh tokens, `domain_hint` for some Entra tenants, or `acr_values` for step-up flows. It cannot override the protocol parameters that the gateway manages: `state`, `nonce`, `redirect_uri`, PKCE, `scope`, `response_type`, `response_mode` and `client_id`.

```yaml
oidc:
  extra_auth_params:
    access_type: offline
```